**Q: I've been trying out skills and custom commands in Claude Code and I'd prefer they didn't run shell inline. Is there a setting for that, or do I have to edit each one?**

One setting handles it: `disableSkillShellExecution`. It stops skills and custom commands in Claude Code from running inline shell, and it covers both kinds, so you don't need a separate key for custom commands.

Its scope is `Any file`. That gives you four choices of location: your user file `~/.claude/settings.json`, the project file `.claude/settings.json`, the local file `.claude/settings.local.json`, or the managed settings that an organization deploys.